Working backward from dollars, a textile exporter's developer tries to estimate how many tokens each claude.ai project consumed in November. The cost rows reflect discounts, so the guess is shaky.

The Usage and Cost Analytics API reports tokens directly through its usage endpoint. That endpoint takes the same parameters as the cost request: `starting_at`, `ending_at`, `limit`, and `group_by` with `claude_project_id` and `tags.claude_project[cost_code]`. The second value groups by project tag, a key and value label on a project, with the exporter's own key in place of `cost_code`. The parser needs one change, because each row has `usage` where the cost report has `cost` (`Usage` and `Cost` in C# and Go). Like the cost request, it can cover up to 31 days. Grouping by project or project tag is in beta and available only to Claude Enterprise organizations with access to project tags.